**Opus and Sonnet, versions 5.5 and 5.6, on Amazon Bedrock**

Claude Opus and Claude Sonnet differ by version in the inference profile prefixes they take on Amazon Bedrock's `bedrock-runtime` endpoint.

| Model | Base ID | Prefixes |
| :-- | :-- | :-- |
| Claude Opus 5.6 | `anthropic.claude-opus-5-6` | `global`, `us` |
| Claude Sonnet 5.6 | `anthropic.claude-sonnet-5-6` | `global`, `us` |
| Claude Opus 5.5 | `anthropic.claude-opus-5-5` | `global`, `us`, `eu`, `jp`, `au` |
| Claude Sonnet 5.5 | `anthropic.claude-sonnet-5-5` | `global`, `us`, `eu`, `jp`, `au` |

The prefix sets where AWS routes the request. AWS adds prefixes over time, so its Anthropic model cards can differ from this list.